**Q: Honest question from someone who hates touching working code: our summarizer runs on `claude-fable-5-1`. Do I have to change it today? And what should the new service we're starting next sprint use?**

Nothing forces a change today. Claude Fable 5.1 (`claude-fable-5-1`) is the previous version and is still served on the Claude API, and the same holds for Claude Mythos 5.1 (`claude-mythos-5-1`). The new service is a different case, since the 5.2 models are preferred for new work:

| Previous version, still served | Preferred for new work |
|---|---|
| `claude-fable-5-1` | `claude-fable-5-2` |
| `claude-mythos-5-1` | `claude-mythos-5-2` |

For your team, that means starting the new service on `claude-fable-5-2`. Note that `claude-mythos-5-2` is open to verified organizations only, and other organizations use `claude-fable-5-2`.